**Choosing by elimination: four requirements, three candidate providers**

In self-hosted Claude Managed Agents, feature support follows the `inference.provider` that answers the server's model calls. A team weighs `anthropic` (the Claude API), `vertex` and `bedrock` for a news-digest agent and tests each requirement in turn.

**Requirement 1: async tools.** All three qualify. The team notes that in AWS GovCloud `async_tools` must be left out when a session is created.

**Requirement 2: fast mode.** This removes `vertex`, where fast mode is not available. `bedrock` survives conditionally: fast mode is off by default and needs `fast_supported` set to `true` in the entry of a model that the provider serves in fast mode.

**Requirement 3: the `web_search` and `web_fetch` tools.** `bedrock` supports neither, and `vertex` would have failed again because it has `web_search` only. Neither gap raises an error, since agents simply run without the unsupported tool. `anthropic` supports both once web tools are turned on.

**Requirement 4: replies only from the model that the agent names.** The remaining candidate needs a setting. On `anthropic`, another Claude model can answer a request that a safety classifier declined. Anthropic picks this fallback model, it might be less capable, and no event reports the change, although the retrieved session shows its ID when it wrote the latest reply. The team sets `inference.model_fallback` to `false`, which only `anthropic` accepts, and applies the change. Declined requests now end the turn with a refusal.

Support can also vary by model and region, so the team reads the provider's documentation before committing. A team planning risk detection would check the risk detection availability details too.